The Adobe Experience Manager plugin, as its Claude marketplace listing describes it, accepts requests written in plain language. Among the tasks the listing names are updating a page or campaign, scheduling content, and finding assets for the experience that the user is authoring. In each case the user writes out what should happen in Adobe Experience Manager (AEM) in ordinary words.